**Naming stored Zoom recordings**

Each downloaded Zoom recording file needs a path in the bucket. One pattern groups files under `recordings/` by meeting UUID and names each one after the meeting topic, file type and extension:

```javascript
const filePath = `recordings/${meetingUuid}/${safeTopic}_${file.file_type}.${file.file_extension}`;
```

The topic is sanitized for filename use beforehand with `topic.replace(/[^a-zA-Z0-9]/g, '_').substring(0, 50)`, which keeps at most 50 characters and yields `safeTopic`. Both the S3 and the Google Cloud Storage examples in the Recording Download Pipeline of the partner-built Zoom plugin (anthropics/knowledge-work-plugins) name files this way.